**Q: How does the rebalance review match my holdings to the analytics platform's securities, and what if one doesn't match cleanly?**

The portfolio-rebalance-review skill in Anthropic's Claude for Financial Advisors plugin calls this re-keying the holdings. It tells Claude to resolve every position through the platform's security search in one batched call rather than one call per ticker. A `unique` result proceeds by its CUSIP. An `ambiguous` or `none` result is never guessed and never silently dropped. The advisor is offered two options: a proxy security that the advisor names, or explicit exclusion, with the portfolio total visibly adjusted down by that position's value. The adjusted total is recorded in the Data Note so that no figure is read against the wrong base.